**Q: `$.turn.step` in my Claude Code mod test gives me a stream. Where's the final result?**

A: It arrives at the end of the stream, so keep calling `next()` until `done` is `true`. In a TypeScript test for `claude plugin test`, register your `turn.step` stub first (an async generator that answers in Claude Code's place), then fire one request and read every piece:

```typescript
const stream = $.turn.step({ turnId: 't', index: 0, model: 'claude-test', messageCount: 1 })
let step = await stream.next()
while (step.done !== true) step = await stream.next()
const result = step.value
```

When the loop ends, `result` is the object that the stub returned, after your mod's `turn.step` hook has had the chance to change it. If the stub returned `answer: 'ok'` and your hook left it alone, `result.answer` is `'ok'`.